**Q: Is the MCP Inspector only a tool runner, or does it show other parts of my server?**

It covers more than tools. In version 1 of the MCP Inspector, the browser-based debugger included with the Python MCP SDK, clicking "Connect" starts your MCP server and brings up a navigation bar. That bar has sections for:

- Resources
- Prompts
- Tools
- Other server capabilities

Tools is the section where you will spend most of your debugging time. Keep in mind that this description is of the version 1 interface. The `mcp dev` command now starts version 2, where you turn on the switch on your server's card in place of clicking "Connect".